While preparing a company-wide migration, Farid spots two problems. A designer was removed from the Claude organization by mistake during an account cleanup, and another resigned months ago, leaving projects and a design system behind.

With "Move everything," which takes an organization's work from standalone Claude Design to Claude, a project stays with its owner on two conditions: the person is still a member of the organization, and their role includes Artifacts. Farid therefore adds the mistakenly removed designer back with the same email before the move runs.

The departed designer's work gets a new owner. When a design system's owner has left the organization, the Primary Owner becomes its owner once it moves, and a departed person's projects usually go to the Primary Owner as well.